Suppose a Python MCP (Model Context Protocol) server has a tool that reads documents, and a developer wants to confirm that it returns the contents of "deposition.md". In the browser-based MCP Inspector from the Python MCP SDK, the developer supplies "deposition.md" as the document ID and presses "Execute Tool" ("Run Tool" in version 1). The tool selected for this example test is `read_doc_contents`.